**Questions and answers: which Zoom classic OAuth scope lists this API?**

These answers follow the classic scopes reference in the oauth skill of the Zoom plugin for Claude (anthropics/knowledge-work-plugins). A classic OAuth scope is a named permission that Zoom associates with specific APIs.

**Where is Move a team in Zoom Contact Center?**
It is under `contact_center_team:write:admin`, along with creating, updating and deleting a team and assigning or unassigning supervisors and agents. Viewing belongs to `contact_center_team:read:admin`, which gets a team and lists teams, parent teams, child teams, supervisors and agents.

**Which scope covers Duplicate an asset?**
`contact_center_asset_library:write:admin` does. It also includes Delete asset items and the create, update and delete APIs for assets and asset categories. Getting and listing assets and categories is assigned to `contact_center_asset_library:read:admin`.

**How does an app reach an engagement's attachments?**
Get an engagement's attachments is associated with `contact_center_attachment:read:admin`. No other API is listed for that scope, which views contact center attachment information.

**Does the read scope for dispositions also cover disposition sets?**
Yes. `contact_center_disposition:read:admin`, described as "View your contact center disposition information", lists Get a disposition set and List disposition sets beside Get a disposition and List dispositions.

**Is there one scope for a sub account's Cisco and Polycom rooms?**
In the Conference Room Connector (CRC) group, `crc_rooms:master` views and manages a sub account's managed Cisco and Polycom rooms information. Managed rooms and room templates can each be created, retrieved, listed, updated and deleted through its associated APIs.